**Deciding which SSH program connects**

Lena manages laptops at a game studio, where developers reach render machines from a terminal with OpenSSH. Now that Claude will connect to those machines too, she wants to decide which SSH program makes the connection.

SSH remote sessions in Claude Desktop on third-party (3P), version 1.40609.0 or later, run the Claude Code engine on a remote host. Claude Desktop connects through the device's OpenSSH client or through its built-in SSH client. Two settings choose the client that devices use: `sshTransport` and `sshClientPath`.

When connecting, Claude Desktop applies the host's entry from the device's `~/.ssh/config`, and it prompts in the app if the host asks for a password or a one-time code. Lena should confirm that her devices have the OpenSSH client, which they need, and prepare the Windows devices, which have further requirements.